**Q: Several teams share our Claude API workspace. Setting a default geography is nice, but anyone can override it in a request. Can I actually block the other option?**

Yes, with the workspace setting `allowed_inference_geos`. An inference geo is the geography where model inference runs, either `"global"` or `"us"`, and this list limits which of them the workspace can use.

When a request sends an `inference_geo` value that isn't in the list, the API answers with a 400 error. For example, if only `"us"` is allowed, a Messages API call with `inference_geo: "global"` fails.

The workspace's `default_inference_geo` has to be one of the allowed values. You can change the list in the Claude Console or through the Admin API. On Claude Models on Google Cloud (Anthropic managed), it is read-only and all geos are allowed.